A subtitle-editing service in Ruby posts to the Claude API with hand-built HTTP requests and doesn't use the Anthropic SDK. To tie those requests to the service's OpenTelemetry traces, one developer has begun writing a helper that assembles tracing headers from strings.

The helper isn't needed. For Claude API requests made without the Anthropic SDK, over raw HTTP or another client, one Ruby call writes the active span's trace context into the request headers:

```ruby
OpenTelemetry::Trace::Propagation::TraceContext.text_map_propagator.inject(headers)
```

`headers` is the set of headers for the outgoing request. A span is one recorded operation in a trace, and the context being written is that of the currently active span. This connects the Claude API's spans to the subtitle service's own trace. Code that does use the Anthropic Ruby SDK takes a different route and makes the SDK call inside one of the application's spans.